`entry.claudeServerToolActivity(for:)` tells you whether a segment of a `Transcript.Response` entry is a server tool call. In Claude for Foundation Models (beta, Swift, OS 27 betas), such a call is an empty text segment; the method returns a `ClaudeServerToolActivity` for it and `nil` otherwise.

```swift
for case .response(let entry) in session.transcript {
  for segment in entry.segments {
    if let activity = entry.claudeServerToolActivity(for: segment) {
      if case .webSearch(let search) = activity.content { print("Searched for \(search.query)") }
    } else if case .text(let text) = segment {
      print(text.content)
    }
  }
}
```

When that turn also calls a client-side tool, the result can come in a later response. The call then has no `outcome` here, and only `claudeServerToolActivities` pairs call and result.